A junior developer at an online bookseller, Amara, is writing a small helper that turns off a workload identity federation rule for one workspace. She is unsure which inputs the helper should ask for and where they belong in the request.

The helper wraps the Claude API's beta Remove Federation Rule Workspace endpoint, which takes two path parameters, both strings. `federation_rule_id` is the ID of the federation rule. `workspace_id` is the ID of the workspace for which the rule should be disabled. They are placed in the URL, rule first and workspace second:

```
DELETE /v1/organizations/federation_rules/{federation_rule_id}/workspaces/{workspace_id}
```

Amara gives her helper two string arguments with those names and builds the path from them. For authentication it sends an OAuth access token with the `org:admin` scope, as Admin API keys are not accepted by this endpoint.